**Q: Why would the Compliance API leave files out of the ZIP for a Slides deck's Artifact version, and can I see which ones?**

The archive's index, `files.json`, lists them in `omitted_files`, each with `original_path`, `sha256`, `size_bytes` and `mime_type`.

Some Artifacts are made from an Artifact type. A type is itself an Artifact and holds files shared by everything made from it, such as the app that displays every Slides deck. `GET /v1/compliance/apps/code/artifacts/{artifact_id}/versions/{version_id}` with `multi_file_format=zip` can leave those shared files out when an organization other than the Artifact's owns the type, as Anthropic does for its built-in types, or when the type has access rules the API does not recognize. Any other file the version points to in another Artifact can also be left out.